An open-source maintainer runs a dependency upgrade bot written in TypeScript on the Claude Agent SDK. Before switching it to Claude Opus 5, which delegates to subagents more readily than prior models, he wants firm ceilings that don't rely on prompt wording.

Claude Code and the Claude Agent SDK offer three deterministic caps:

- `CLAUDE_CODE_MAX_SUBAGENT_SPAWN_DEPTH`, an environment variable that caps subagent depth.
- `CLAUDE_CODE_MAX_CONCURRENT_SUBAGENTS`, an environment variable that caps subagent concurrency.
- `max_budget_usd`, the SDK option that caps spend, spelled `maxBudgetUsd` in TypeScript.

His bot sets both environment variables and passes `maxBudgetUsd`. One step comes first: older versions of Claude Code don't have these caps. Since his project pins its SDK version, he updates Claude Code and the pinned SDK before pointing the bot at Claude Opus 5.